**Q: We have a house format for retros. How do I get Claude Cowork to follow it, and where do the finished docs end up?**

Set a working folder in Claude Cowork and keep three things in it: your retro template, the running action-items list and last sprint's retro. For example, a folder `Platform / retros / 2026-sprint-08` might hold:

```
retro-template.md
sprint-07-retro.md
retro-action-items.md
```

Claude reads the format from that folder. It then writes both documents back, so the new sprint retro and the on-call handoff live next to their predecessors. The one folder serves as both the reference for your format and the destination for the drafts.